A Legacy ZDR (legacy zero data retention) arrangement does not settle retention for every Claude model at once. For some models, data must be retained for 30 days, and the way around that is for the organization to qualify to use them with zero data retention. The Legacy ZDR rule is set model by model, so each one needs checking in the model-specific data retention requirements. Anthropic calls the models in this group Covered Models.